A board-game companion app answers rules questions with Claude Opus 5. Each request begins with the same long rulebook, so the developer pays the full $5 per million input tokens for identical text again and again.

Prompt caching fits this pattern: the repeated text is written to a cache and later read back at a lower rate. The Claude Opus 5 prices, per million tokens (MTok), are:

| Operation | Price |
| --- | --- |
| 5-minute cache write | $6.25 / MTok |
| 1-hour cache write | $10 / MTok |
| Cache read | $0.50 / MTok |

A write costs more than normal input, and a read costs a tenth of it, so the saving comes from reusing the rulebook across questions. Length also matters. The minimum cacheable prompt on Claude Opus 5 is 512 tokens, so a full rulebook qualifies while a 300-token instruction block is too short.